A Go program that wants Claude's reply delivered as a series of events needs a streaming request to the Messages API. In the Anthropic Go SDK, the developer fills in `anthropic.MessageNewParams` with `Model`, `MaxTokens` and `Messages`, wraps the prompt with `anthropic.NewTextBlock` and `anthropic.NewUserMessage`, and passes the parameters and a context to `client.Messages.NewStreaming`.

```go
params := anthropic.MessageNewParams{
    Model:     "claude-opus-5-6",
    MaxTokens: 64000,
    Messages: []anthropic.MessageParam{
        anthropic.NewUserMessage(anthropic.NewTextBlock("Write a haiku")),
    },
}
stream := client.Messages.NewStreaming(ctx, params)
```